**Two of our `read:compliance_org_data` keys broke when the Compliance API went off, but one returns `400` and the other `404`. Same scope. What gives?**

The likely difference is whether each key has an organization of its own. While the Compliance API is off, the Claude Enterprise Plugins API answers a `GET` with `400` when the key has `read:compliance_org_data` and neither `read:plugins` nor `read:org_audit`. A key with no organization of its own is treated differently: it gets `404` on every request during that time.

Such a key has one more rule, which applies even when the Compliance API is on. It has no home organization to fall back on, so it must always pass the `organization_id` query parameter to name the organization to read.